A Java crop-advice service for farm cooperatives supports several ways of reaching Claude and null-checks each backend's settings at startup. On v3 of the Anthropic Java SDK, assignments like `String apiKey = backend.apiKey();` no longer match the return type.

These backend getters returned a nullable value in v2 and return an `Optional` in v3:

- `apiKey()` and `authToken()` on `AnthropicBackend`, both `Optional<String>`
- `apiKey()` and `awsCredentialsProvider()` on `BedrockBackend`
- `resource()` on `FoundryBackend`, renamed from `getResource()`

A presence check replaces the null check:

```java
// v2
String apiKey = backend.apiKey();
if (apiKey != null) {}

// v3
Optional<String> apiKey = backend.apiKey();
if (apiKey.isPresent()) {}
```

The service's code for `apiKey()` on `AwsBackend` and `BedrockMantleBackend` can stay, because those two already returned an `Optional<String>`.